**Giving an MCP tool a name, a description and described parameters**

A Python function can keep one name while the MCP tool built from it has another. In code for version 1 of the MCP Python SDK, the function `read_document` becomes the tool `read_doc_contents`:

```python
from mcp.server.fastmcp import FastMCP
from pydantic import Field

mcp = FastMCP("DocumentMCP", log_level="ERROR")
docs = {"report.pdf": "The report details the state of a 20m condenser tower."}

@mcp.tool(name="read_doc_contents", description="Read the contents of a document and return it as a string.")
def read_document(doc_id: str = Field(description="Id of the document to read")):
    if doc_id not in docs:
        raise ValueError(f"Doc with id {doc_id} not found")
    return docs[doc_id]
```

Each parameter gets its type from a hint and its explanation from `Field`. The tool's own name and explanation come from the `name` and `description` arguments of `@mcp.tool`. Note that the `FastMCP` import fails on version 2.